# Worked example: auditing a Claude Code runner VM

An administrator has built a Linux VM where a self-hosted Claude Code runner runs as the user `claude`, behind the self-hosted Agent Proxy (public beta). Sessions run as that same user, so she audits what it can reach on the host.

**Tracing.** She reads the Yama setting:

```bash
cat /proc/sys/kernel/yama/ptrace_scope
```

It prints `0`. A value of 1 or more for `kernel.yama.ptrace_scope` is required so that a session can't trace the runner, and she sets it in the VM's image. The startup configuration would also have worked. Had the file been absent, she would have switched to a kernel that enables Yama.

**Sockets and services.** No local service, and no Unix socket that `claude` can connect to, may forward traffic or run actions on that user's behalf. The example runner unit hides host sockets under `/run` and `/tmp`, so she searches other folders for socket files that `claude` can write to. Then she looks for listening sockets that have a name but no file:

```bash
cat /proc/net/unix
```

One entry belongs to a service that forwards traffic for the user. Her options are to stop it or move it, and she stops it.

**Metadata.** The egress check script tests example cloud metadata addresses. Where a cloud control does the blocking, an address can still answer, so the test in that case is to request credentials in the way the cloud's documentation describes and confirm that neither credentials nor a token come back. She finishes by reading the VM's user data to confirm that it holds no secret.